Ibrahim moved his webinar-registration app to a new server. Now a credential that Zoom handed over seconds ago is reported as out of date, even though it should be good for an hour.

The token lifecycle guide in the partner-built Zoom plugin's OAuth skill, kept in Anthropic's knowledge-work-plugins repository, lists this symptom among its debugging cases: "Token expired" immediately after getting the token. A Zoom access token, which authenticates API requests, lasts 1 hour in all OAuth flows. The cause the guide gives for the instant error is an incorrect server clock.

Its solution is to sync the server's time, for example with this command:

```bash
# Sync server time
sudo ntpdate -s time.nist.gov
```

Ibrahim runs it on the new machine to correct the clock.